A linter rule against `any` has just been switched on at a company that sells inventory software to bakeries. The module that calls Claude now shows warnings on the request object and on the reply, and nobody remembers which fields exist.

The Anthropic TypeScript SDK ships definitions for all request parameters and response fields. `Anthropic.MessageCreateParams` types the argument of `client.messages.create()`, with fields such as `model`, `max_tokens` and `messages`. `Anthropic.Message` types what the call returns.

```typescript
const client = new Anthropic();

const params: Anthropic.MessageCreateParams = {
  max_tokens: 1024,
  messages: [{ role: "user", content: "Summarize today's flour usage." }],
  model: "claude-opus-5-6"
};
const message: Anthropic.Message = await client.messages.create(params);
```

Each method, request parameter and response field is also documented in docstrings. Most modern editors display them on hover, so the team can check a field without leaving the file.